A teacher of ninth-grade physical science notices that her students' write-ups state one conclusion and never mention that someone might see the data another way. Anthropic's `k12-lesson-plan-creation` skill addresses this in the Explanation/Modeling phase of its grades 9–12 science lessons, which takes 15 minutes and follows Scientific Argumentation.

The phase is a sustained written explanation or the construction of a formal model. It uses the Science and Engineering Practices (SEPs) at full sophistication. Students might develop a mathematical model, construct a scientific explanation that cites quantitative evidence, or design a solution with an engineering justification.

Whichever form the work takes, acknowledging a counterclaim or an alternative model is required. A write-up from her class that gives a single explanation and ignores the alternatives would not meet that requirement.